A portfolio manager reading a draft stock report wants to see how the target value was reached and how the company stacks up against peers, but finds only a single number. The quality checklist in the initiating-coverage skill, part of the equity-research plugin in Anthropic's anthropics/financial-services repository, lists the valuation tables an initiation report must carry. A comparable companies table needs a statistical summary giving max, 75th, median, 25th and min. A DCF (discounted cash flow) calculation table runs 30-40 rows. A WACC (weighted average cost of capital) calculation table runs 8-10 rows. Two sensitivity tables are required, along with 2-3 additional financial or competitive tables. She can send the draft back with that list.